A remote managed MCP server (an administrator-deployed connector in Claude Desktop on 3P) can be added, changed, or removed without a restart in version 20.24353.0 or later, applying at the next configuration check. A restart is still requested when:

- the first server is added or the last removed
- the server is built in, local (`stdio`), runs a helper script, has the `policy-only` transport, or replaces web search or Web Fetch
- an `ask` or `blocked` rule, or a server with one, is added or removed
- a server is removed, or its `url` or `name` changes, while `orgPluginSettings` is set or any such rule exists
- `toolTimeoutSec` or another restart-requiring setting changes